Two months of work produced the AI study tool that anchored a note-taking app's 2024 back-to-school release. One reason the integration went smoothly, according to Chief Product Officer Marc Provost, was that the team had Claude improve its own prompts and help fix issues. The tool was Notability Learn, from Notability. Its live Smart Notes, which summarize recordings as they happen, arrived afterward along with new quiz types, summaries and takeaways, in updates scheduled around new Claude releases.